"Which IP address should I let in?" asks a network administrator whose company site accepts traffic only from a short list of addresses and regions. A developer needs the site to pass a domain ownership check before publishing an internal-tools MCP server.

There is no single address to give him. The hosted MCP Registry (currently in preview) runs on Google Cloud, so when someone runs `mcp-publisher login http`, the request for `/.well-known/mcp-registry-auth` arrives from Google Cloud addresses. It does not come from a fixed address that can be allowlisted per request.

His existing rules are a usual cause of failure: a geo-block or IP allowlist that excludes Google Cloud address ranges stops the Registry's request, and verification fails. He has to adjust those rules so that requests from Google Cloud can reach the verification path over HTTPS before the developer retries the login.